An office manager at a small IP firm hopes that new matter software will catch conflicts of interest and clear out old files on schedule. The matter-workspace skill in the ip-legal plugin of Anthropic's claude-for-legal repository does neither, and says so.

It does not run a conflicts check. Conflicts remain the job of the practitioner or the firm, and the intake interview only captures what the user declares about clients and counterparties.

It also does not enforce retention. Running `/ip-legal:matter-workspace close <slug>` moves the folder to `matters/_archived/<slug>/` and deletes nothing, and retention policy is out of the skill's scope. The manager should keep the firm's own conflicts process and its own retention policy in place; archived matters stay readable for those purposes.